**Q: We run Claude on several clouds. Which span attribute says where a request was served? I expected Claude Platform on AWS to show up as `aws.bedrock`.**

The attribute is `gen_ai.provider.name`, a string on every OpenTelemetry span from the Claude API and the Anthropic SDK. It names the platform that serves the request and has three values:

- `aws.bedrock` on Amazon Bedrock, including Amazon Bedrock (`bedrock-mantle`)
- `gcp.vertex_ai` on Claude Models on Google Cloud (Google managed)
- `anthropic` everywhere else

Claude Platform on AWS is a separate platform from Amazon Bedrock, so its spans have the value `anthropic`. The Claude API, Microsoft Foundry, and Claude Models on Google Cloud (Anthropic managed) also report `anthropic`, which means that this attribute alone doesn't distinguish among those four platforms.